Sign-out in the Claude Code VS Code extension changed in version 2.1.335 (December 3, 2026). With no Claude view open, a sign-out that fails shows an error, and you may stay signed in. When Claude Code runs behind a process wrapper, the notice says where the sign-out ran.